The `customer-inquiry-intake` skill of the Claude for Manufacturing plugin tells Claude to print every document it produces in the reply, in full. Saving a copy as Word or Excel is fine, never as `.txt`, but a file instead of the reply is not, because "a document only on disk has been neither seen nor checked". Three further rules apply. A record handed to another skill is saved and summarised, never pasted as raw YAML. Memory blocks are written where the plant's memory lives. The name on an approval is asked for, never taken from the account.